**First day with the CLI and a Google Cloud project**

Someone holding a project ID and a workspace ID wants to call Claude Models on Google Cloud (Anthropic managed) from a terminal. The sign-in happens with Google's tool, not with `ant auth login`, which has no role here:

```bash
gcloud auth application-default login
```

Both IDs reach the `ant` CLI (latest release, at least 1.43.0) as `--google-cloud-project` and `--google-cloud-workspace-id`, or as `ANTHROPIC_GOOGLE_CLOUD_PROJECT` and `ANTHROPIC_GOOGLE_CLOUD_WORKSPACE_ID`. Setup is confirmed when the active credential reads `Google Cloud` in the output of `ant auth status`.